A marketing lead at a software company buys ads on Google Ads and Facebook, while her colleagues track contacts and deals in HubSpot and Salesforce. She has to decide where next quarter's spending goes, and raw exports from four platforms are slowing her down.

All four platforms are named in the Claude marketplace listing for the Coupler.io plugin. According to that listing, the plugin fetches raw data from platforms like Google Ads, Facebook, HubSpot and Salesforce and transforms it into "actionable intelligence." The listing gives the aim as "smarter, faster decision-making with accurate, up-to-date business information." These four are examples, since the same listing speaks of hundreds of sources. To use the plugin, she adds it to Claude from the marketplace, and it reaches the data by connecting to her Coupler.io data flows.